**The system prompt as a prefill alternative**

The system prompt is the `system` field of a Claude Messages API request. It replaces a prefill, the final `assistant` message that only Claude 4.5 and earlier models accept, in two cases. For an output format other than schema-following JSON, describe the format there. To skip a preamble, use it to ask for a direct answer. The trade-off is certainty: a prefill sets how the response starts, while a system prompt instruction doesn't guarantee it. Code should therefore check the response's text.